**Asking a quick question without changing the subject**

Jonas is learning web development and is deep into a session where Claude is rebuilding his login flow. A term in the code confuses him. He would like an explanation, but he worries that a tangent will pull the conversation away from the job, so he writes the question on a sticky note for later.

A side chat in Claude Code Desktop, the Code tab of the Claude desktop app, is made for this moment. He opens a side chat and asks his question there, without derailing the main thread. The main thread is the session itself, the conversation with Claude about his code, and it stays focused on the login flow while he gets his answer. Using the Code tab requires a Pro, Max, Ultra, Team, or Enterprise subscription.